**Q: Does the vendor AI review in Anthropic's claude-for-legal repo only look at the contract, or does it compare it with our own AI policy too?**

It does both. The `/vendor-ai-review` skill in the ai-governance-legal plugin (anthropics/claude-for-legal) has a step called the AI policy consistency check. After the term-by-term review, Claude is told to cross-check the vendor's AI terms against your team's AI policy commitments, which are stored in the plugin's practice file:

`~/.claude/plugins/config/claude-for-legal/ai-governance-legal/CLAUDE.md`

The instruction is to flag every mismatch, and the reason given is short: "One of them has to change." If your policy commits to one thing and the vendor's terms allow another, either the policy or the contract needs revising.